**A two-turn conversation with Claude on Bedrock, start to finish**

*Q: Could someone show the order of operations for asking Claude a question and then a follow-up on Amazon Bedrock in Python? I keep losing track of what goes where.*

Start with an empty list, add the question, get the answer, save that answer in the list as an assistant message, add the follow-up, and call again with the full list. `client` is your Bedrock client and `model_id` is the Claude model ID.

```python
def add_user_message(messages, text):
    messages.append({"role": "user", "content": [{"text": text}]})

def add_assistant_message(messages, text):
    messages.append({"role": "assistant", "content": [{"text": text}]})

def chat(messages):
    response = client.converse(modelId=model_id, messages=messages)
    return response["output"]["message"]["content"][0]["text"]

messages = []
add_user_message(messages, "What's 1+1?")
answer = chat(messages)
add_assistant_message(messages, answer)
add_user_message(messages, "And 3 more added to that?")
answer = chat(messages)
print(answer)
```

The second `chat` call sends three messages, so Claude can see that 3 is being added to 2.